The "two-letter rule" belongs to the dsar-response skill in the privacy-legal plugin of Anthropic's claude-for-legal repository. It requires every Data Subject Access Request (DSAR) to produce two letters: a prompt acknowledgment, targeted for same-day to 3–5 days after receipt, and a substantive response by the statutory deadline. According to the skill, most regimes either require or expect an acknowledgment separate from the substantive response, so one combined letter sent on day 45 is a process failure even if it is substantively correct.